An effective spend limit row from `GET /v1/organizations/spend_limits/effective` in the Claude Enterprise Spend Limits API can contain these fields:

```json
"amount": "50000",
"currency": "USD",
"period": "monthly",
"source": { "type": "seat_tier", "seat_tier": "enterprise_standard" },
"spend_limit_id": "spl_01XyZaBcDeFgHiJkLmNoPq",
"period_to_date_spend": "31402.5"
```

Amounts are in cents, so this member has a $500.00 monthly limit and has spent about $314.03 this month. The `source` value shows that the limit was resolved from the `enterprise_standard` seat tier, and `spend_limit_id` references the configured limit.